The side panel of a news-summarizing browser extension is fed by one streaming connection to the Claude Messages API. Its developer wants a second model to answer when the first reply is stopped, and assumes this means building logic to juggle two streams.

With Claude Platform's fallback options, one stream is enough. After a streaming refusal (a safety classifier halting the response), server-side fallback retries inside the API and client-side fallback retries in the SDK. In both cases the second model's events are added to the stream that is already open, so the extension's reader keeps consuming the stream it started with.

Claude Haiku 5.5 comes with two limits. Server-side fallback isn't available there, and client-side fallback retries only some refusals in a stream. The panel should keep checking for `stop_reason` `"refusal"` at the end and show its own message when it appears.